**I'm an engineer with no admin rights. Which people do I need to email before I can tag projects in our Claude Enterprise organization, and what do I ask each for?**

Once your organization has access to project tags, which are in beta, you need help from two roles.

Ask an **organization owner** for the tag key, the category that you'll report on, such as `cost_code`. They create it on the tags page at https://claude.ai/admin-settings/tags, under **Organization settings** in claude.ai.

Ask the **primary owner** for an Enterprise Admin API key. They create it in claude.ai, and it has to be in the organization that holds the projects. List every scope that you need in that email, because a scope can't be added to an Admin API key later.